**Q: My agent, built on the Claude Agent SDK, has spent a whole session analyzing our auth module, and we've been heading toward JWT. Now a teammate wants to see what OAuth2 would look like. I really don't want to derail the JWT conversation. What's the move?**

Fork the session. Forking is how you explore an alternative approach without losing the original thread. The fork starts with a copy of the history, so the agent already has its analysis of the auth module.

Call `query()` with `resume` set to your session ID, enable `fork_session=True` (Python) or `forkSession: true` (TypeScript), and send a prompt such as "Instead of JWT, outline how OAuth2 would work for the auth module". The OAuth2 discussion lives under the fork's new ID. Resuming the original ID carries on down the JWT path. Any files the fork edits do change on disk.